**Tasks appear although `coworkTabEnabled` was turned off**

Members of a Claude Desktop 3P organization can have tasks in current app versions even though an admin once turned off the switch for `coworkTabEnabled`. If Chat or tasks were on before, the old settings give members Unified Claude, tasks included, until an admin saves the new control. The Enterprise Admin Console no longer shows that old switch, nor **Chat** or **Advanced file analysis**. All three gave way to the **Unified Claude** switch, for the experience that combines chats and longer tasks.